**Q: I assume the Bird plugin for Claude exposes a small hand-picked set of tools that lags behind the Bird dashboard. Am I wrong?**

By Bird's account, yes. Its Claude marketplace listing says the plugin's tools are generated from Bird's live API, which is the same surface that Bird's own dashboard runs on. Bird draws two consequences from that. First, the tool list your client shows is always the current one, and it grows as Bird does. Second, coverage follows your account: in Bird's words, "Whatever your account can do, Claude can do here." The tools come from the API itself, so Bird describes them as keeping pace with the product.